**Writable folders and protected paths in Claude Code's Bash sandbox**

Writable folders and protected paths define where a command can write when Claude Code's Bash sandboxing is on. A sandboxed command can fail if it writes somewhere outside the writable folders, and it can also fail if it writes to a protected path, of which `.git/config` is one example. Such failures surface as errors like `Read-only file system`, `Device or resource busy`, or `Operation not permitted`.